The initiating-coverage skill in Anthropic's anthropics/financial-services repository has a deliverables policy for its five equity research tasks: Claude is told to deliver only the outputs that each task specifies. Extras such as completion summaries, executive summaries, quick reference guides, next steps documents and task completion reports are not to be created. The skill's explanation is, "These extras waste context and are not part of the professional workflow."